Claude Platform on AWS and the Claude API share one support entry for the agent toolset, the built-in tools (such as `bash`, `edit` and `web_search`) that Claude uses in Claude Managed Agents sessions. On both platforms the toolset is offered through the Managed Agents API, its status is beta, and it covers all models. The required beta header is `managed-agents-2026-04-01`.